**Work Tickets for a Vendor-Link Application**

A coordinator preparing an application to Anthropic for zero data retention or Enterprise Frontier Safeguards (beta), opened from a software vendor's link to the Verification Portal, can file these tickets. File them early, because other teams hold most of the answers.

**Legal.** Send the legal name and addresses; the registration country, number and date; and the majority owner, attaching any record of ownership.

**Finance.** Choose at least one figure that is publicly available (revenue, valuation, funding raised, or number of employees) and cite its source.

**Cloud admins.** List IDs for our other Claude organizations, AWS accounts, Google Cloud projects and Azure subscriptions that use Claude. For Google Cloud, give project numbers.

**Product.** Do people outside our organization use a product we built on Claude? Can they prompt the model? Include a product link and a brief description.

**Adjustments by organization type**

- A private university adds its accreditation ID and may drop the registration number from the Legal ticket.
- A public university adds its accreditation ID and a government web page that names it. It may close the Finance ticket and drop both the majority owner and the registration number.
- A public body, such as a government agency, adds a government web page that names it. It may close the Finance ticket and drop the majority owner and registration details.
- A separate legal entity, or a lab, enterprise or fund that a government owns or controls, still supplies registration details.

**Hold condition.** A government agency that the portal asks for a business check should consult its Anthropic account team or contact support before beginning that check.